To avoid copies, Ingrid's team links shared skills into each Claude Code plugin with symbolic links. A validation run shows warnings about content that wasn't read, and she wonders whether the linked files were checked.

They weren't. `claude plugin validate` doesn't follow symlinks inside the directory you name, and the warning depends on where the link is:

* When a `skills`, `agents`, or `commands` directory under the plugin root or the `.claude` root is a link, Claude Code warns that nothing in it was read.
* When an entry inside a `skills`, `agents`, or `commands` directory is a link, Claude Code skips it. It warns, per directory, how many entries it skipped that a session would load.

A run without `--strict` can pass with these warnings, so Ingrid reads them. Adding `--strict` treats warnings as errors and fails the run.